**Q: Setup script needs to call an authenticated API. Key is already saved on the Claude Code cloud environment. How do I get it sent?**

Put `with-network-secrets` before the command in the setup script, which is the script a cloud environment runs before Claude starts working. For a network secret saved for `api.example.com`, the line looks like this:

```text
with-network-secrets curl https://api.example.com
```

The usual matching rule decides what gets the key: Anthropic's agent proxy attaches a network secret when the request's host is one listed on that secret. Hosts the proxy always excludes, such as `pypi.org` and `registry.npmjs.org`, don't receive it. Network secrets exist only on Anthropic-hosted environments, not self-hosted ones.